**A report of unchanged length no longer fits**

Imagine a weekly report generator whose `max_tokens` value was tuned closely on Claude Sonnet 4.6. After switching to Claude Sonnet 5, a report with equivalent wording might be cut off before its end. Identical text now counts as about 30 percent more tokens, with the precise growth varying by content and workload shape. The cause is the new tokenizer that Claude Sonnet 5 uses.